**Uncheckable lockfiles and unreadable text in a directory plugin**

A second lockfile, an `.npmrc`, `workspaces`, `overrides`, or a Git source can each leave the Claude plugin directory unable to check a lockfile, whether it serves hooks and scripts or a server. Following the directory's lockfile rules resolves this. Separately, a text file that the directory can't read must be deleted or re-saved as UTF-8 below 4 MiB. For an organization with Verified status, either problem gets a new plugin refused, or an update that adds it, under the finding **Installs code in a way the directory can’t check**.